Explore, Claude's page for finding artifacts that coworkers have made by describing them to Claude, has different defaults by plan. It is on by default for Team. On Enterprise it is off until an owner turns it on in organization settings. At its launch on December 9, 2026, it wasn't yet available to HIPAA-ready organizations. Team and Enterprise users reach their company's page by selecting Explore in the sidebar.